**Where to put a pull request review checklist in Claude Code**

Review criteria are needed at one moment: when someone asks Claude Code to review a pull request. During work on new code, they have no reason to occupy the context. Putting the PR review checklist in CLAUDE.md would load it into every conversation anyway. Making it a skill avoids this, since a skill loads on demand and this one activates on a review request.